# Code review: an MDM configuration for artifacts in Claude Desktop on 3P

**Stated goal:** in Claude Desktop on third-party (3P), give users Slides without Design, and turn off live artifacts, the interactive pages that Claude saves on the device.

```json
{
  "artifactsEnabled": false,
  "artifactsSlidesEnabled": true,
  "artifactsDeviceAccessEnabled": true
}
```

**1. Slides stays off.** `artifactsSlidesEnabled` and `artifactsDesignEnabled` work only while `artifactsEnabled` is `true`. Omitting `artifactsDesignEnabled` is the right way to enable Slides alone.

**2. Live artifacts are untouched.** `artifactsEnabled` governs Design and Slides artifacts only. Live artifacts have separate keys that apply whatever its value, in Code sessions too. The off switch is `liveArtifactsEnabled` set to `false`.

**3. The third key works against the goal.** `artifactsDeviceAccessEnabled` set to `true` lets live artifacts use the camera and the microphone, and a live artifact can save what it captures or send it to Claude. The key is off until set and needs version 20.3155.0 or later, so devices should be updated first. Claude Desktop asks the user before first use, and the answer can be changed under **Permissions** in the live artifact's **⋯** menu. Drop the key here.

```json
{
  "artifactsEnabled": true,
  "artifactsSlidesEnabled": true,
  "liveArtifactsEnabled": false
}
```

**Side effect:** from version 20.3155.0, `artifactsEnabled`, `artifactsDesignEnabled` and `artifactsSlidesEnabled` also decide whether Design and Slides are available in Code sessions.

**Narrower options:** to keep live artifacts with limits, set `artifactsClaudeEnabled` to `false` so that they can't ask Claude, or `artifactsConnectorsEnabled` to `false` so that they can't call users' connectors. Both need 19.9903.0 or later. From 20.10192.0, turning off the connectors key also stops users from sending designs to other apps.